**If we host everything with self-hosted Claude Managed Agents, conversations and tool output never leave our network, correct?**

That's not correct. You host the service and the sandboxes, but the model runs at Anthropic or at a provider that you choose. Every time your server makes a model call, it sends the conversation up to that point to this inference provider. Tool inputs and tool results are part of what it sends, even though the tools themselves ran in your sandboxes.

The Claude API is the default destination. You can direct model calls to Amazon Bedrock, Claude Models on Google Cloud (Google managed), Microsoft Foundry, or your own model gateway, and the conversation then goes to that provider. Agents, sessions, and session history are stored on your infrastructure.